**File content or file metadata (Anthropic Python SDK, beta)**

A program that needs the information describing a file makes a GET request to /v1/files/{file_id} and receives a `BetaFileMetadata`. A program that needs what the file contains makes a GET request to /v1/files/{file_id}/content and receives a `BinaryAPIResponse`. The Anthropic Python SDK keeps the two apart in its beta files resource: metadata comes from `client.beta.files.retrieve_metadata(file_id)`, and content comes from `client.beta.files.download(file_id)`, both called on the SDK client, `client`.

```python
info = client.beta.files.retrieve_metadata(file_id)  # BetaFileMetadata
data = client.beta.files.download(file_id)           # BinaryAPIResponse
```